**Q: Sometimes I honestly can't tell whether an issue needs action before closing or is just a post-closing covenant. What does Anthropic's diligence skill do with those?**

It sends them forward with a flag. The diligence-issue-extraction skill in the claude-for-legal corporate-legal plugin calls these gray-zone findings, and it tells Claude to hand them to the closing-checklist skill with the uncertainty marked. Nothing is locked in by doing so, because closing-checklist can drop the item if the purchase agreement says otherwise. The skill explains its preference in one sentence: "Under-handoff is a one-way door; over-handoff is corrected in review."